An in-house lawyer with a small team does not want to design every AI-assisted tool from a blank page. She would prefer a ready starting point that her team can fill with the company's own information and then pass along to colleagues in sales and procurement.

Claude for Legal includes ready-to-use artifacts for legal work. Teams can adapt these artifacts with their own data and connectors, the links between Claude and the tools a team already uses, and can share them across the business. Her path has three steps: start from a ready-made artifact, adapt it, and share it. The launch is described in "Introducing artifacts for legal work." A companion resource, "How legal teams can get started with Claude," shows how the artifacts get a team started quickly and how Claude works in Word and Outlook.